A sales team looking for a place to begin with Claude Cowork can follow the first of two patterns described by Anthropic's Travis Bryant: schedule the prep so nobody has to remember it, and build the team's required format into the skill so time goes to commentary instead of formatting. Baseline skills for this already exist, call prep among them, and they are intended to be adapted to each team's real way of working. They ship in Anthropic's Sales plugin.